**Where `/policy-redraft` writes its output**

The `/policy-redraft` skill, part of the regulatory-legal plugin in Anthropic's claude-for-legal repository, tells Claude where to save a proposed policy redraft. If a matter workspace (the plugin's folder for a specific legal matter) is active, the file goes there. If none is active, it goes to the current working directory or to a location the user names. The skill also instructs Claude not to write to the policy library source directory.